**Q: I run marketing for a small company and was told the Peec AI plugin for Claude only measures my own brand, with no way to see how rivals are doing. Is that right?**

No, competitor comparison is part of what the plugin claims to do. According to its listing in the Claude marketplace, the Peec AI plugin monitors and analyzes a brand's visibility across AI search engines. The listing names three things that it tracks: visibility, sentiment and share of voice. It also says these can be compared to competitors. The exact wording is: "Track your visibility, sentiment, and share of voice and compare to competitors." So by the listing's own description, you can look at your brand's standing in AI search engines next to that of your rivals.